**Code review: keys that don't belong in `.claude/settings.json`**

A pull request adds these five keys to the repository's Claude Code project file, `.claude/settings.json`:

```text
syncClaudeAiPlugins
useAutoModeDuringPlan
vimInsertModeRemaps
strictKnownMarketplaces
taskOutputMaxChars
```

Every Claude Code setting has a scope, meaning the files it can go in, and none of these five should merge here.

**`syncClaudeAiPlugins`.** In terminal sessions, this key can stop loading the plugins enabled on a claude.ai account and stop downloading new ones. Its scope is user, local or managed settings. The companion key `syncClaudeAiSkills`, which can stop downloads of the skills enabled on that account, has the same scope. Move either one to `~/.claude/settings.json` or `.claude/settings.local.json`.

**`useAutoModeDuringPlan`.** This lets the auto mode classifier review shell commands in plan mode. The author wants prompts instead, which takes `false`, but project settings are outside the key's scope of user, local or managed. Put this in `.claude/settings.local.json`:

```json
{
  "useAutoModeDuringPlan": false
}
```

**`vimInsertModeRemaps`.** It maps a two-key INSERT-mode sequence, `jj` for example, to Escape. Only user or managed settings accept it, so the local file is not an option. The author's `~/.claude/settings.json` is the right place.

**`strictKnownMarketplaces`.** Allowlisting the plugin marketplace sources that users can add and install from is a managed-only control. A repository can't set it, so the request goes to whoever deploys the organization's managed settings.

**`taskOutputMaxChars`.** Delete it if the team runs Claude Code v2.1.277 or later. That version removed the key along with the `TaskOutput` tool that it sized.